`accommodations_search` is the only tool named on the claude.com marketplace listing for the Booking.com plugin for Claude. It appears under the listing's "Tools" heading, with no other entry beside it. The plugin that it belongs to is described as a way to search, compare and find stays, including hotels and homes, directly in Claude.